**How do I get into something like the Cyber Verification Program? Is there a form somewhere?**

Start at Anthropic's Verification Portal. Anthropic offers several verification programs, the Cyber Verification Program among them, and it also offers access to models that might not be generally available. The Verification Portal shows which programs are available to your organization, and it is also where you apply for them. Applying does not give you access by itself: your organization has to be approved first, and only then does Anthropic issue the program to the organization so that it can be put to use in the Claude Console.